**Someone on my team wrote `max_tokens` = 64,000 in our agent's config. That looks enormous. Typo?**

Probably deliberate. For agentic work on the Claude API, 64,000 is the recommended `max_tokens` setting, and it is also the published starting point at `xhigh` or `max` effort. Where a single cut-off attempt is costly, you can go higher, up to the model's maximum output.

Two checks are worth making. First, confirm that the code streams the response, because responses that large should be streamed. Second, read the target model's section of the Effort parameter documentation: if a `max_tokens` value is recommended there, it replaces the 64,000. The cap is a backstop that the model never sees, so lowering it truncates responses instead of making them more concise.